**Q: I want to benchmark as many advisor models as possible against one fixed working model. Which model gives me the most options?**

Use Claude Sonnet 4.6 (`claude-sonnet-4-6`) or Claude Haiku 4.5 as the executor, meaning the model in the top-level `model` field that runs the task and consults the advisor. In the Claude API's advisor tool (beta), these two accept more advisors than any other executor, 17 each:

- Claude Mythos 5.2, 5.1 and 5
- Claude Fable 5.2, 5.1 and 5
- Claude Opus 5.6, 5.5, 5, 4.8, 4.7 and 4.6
- Claude Sonnet 5.6, 5.5, 5 and 4.6
- Claude Haiku 5.5

Claude Opus 4.6 comes next with 16, lacking only Claude Sonnet 4.6.